**Questions and answers: custom code blocks in Softr apps built with Claude**

*What is Softr?*
Its listing in the Claude marketplace calls it an AI app builder that turns data into apps, portals and automations, under the tagline "Build internal tools, workflows and databases all in one platform." Claude works with it through the Softr connector.

*Can an app include custom code?*
Yes. Any page of a Softr app can be extended with a custom code block, and Claude writes that block for the user.

*What if a new version of the block turns out worse than the old one?*
Every version of the block is saved, so the user can roll back.

*Which tools deal with code blocks?*
Three of the connector's tools have `vibe_coding_block` in their names: `create_vibe_coding_block`, `connect_vibe_coding_block_data_source` and `disconnect_vibe_coding_block_data_source`.

*Which tools deal with the app around the block?*
The connector's application tools include `create_application`, `create_page`, `add_application_user`, `configure_application_sign_up` and `configure_application_email_sender`.

*Does the team have to return to the chat to change what Claude built?*
According to the listing, it does not. Everything Claude makes through the connector appears in Softr Studio exactly like work done by hand, and the user and their team can go on editing in the visual builder afterward. In the listing's words, "nothing is locked into the chat."